Skills in Claude are an extension mechanism: each skill gives Claude access to specialized knowledge and workflows that widen what it can do. Every Claude plan includes them, namely Free, Pro, Max, Ultra, Team, and Enterprise, but they work only when code execution is enabled. Outside the Claude apps, skills are available in Claude Code. API users can use them too, in beta, provided they are using the code execution tool.